**Wanting every reply shaped the same way in Claude Code**

Someone who wants all of Claude's replies in a Claude Code session to be shorter, formatted a certain way, or written from another role, such as a writing assistant, needs something that covers the whole session. The feature for this is an output style, which takes a single command to change. Two limits apply. A style isn't enforced, so a guaranteed action belongs in a hook instead. A style also touches every response, so guidance for just one kind of task belongs in a skill.